**My understanding is that after I give Claude for Manufacturing our rates, it shows the numbers back just once so I can check them. Correct?**

That's correct. Under the plugin's `onboarding` skill, the approval draft includes a part headed "Commercial rates — internal, check these before you say yes", which lists each rate's value. That is the only place in the conversation where the values are restated. The question asking for your yes names the rates without their values, and so does the confirmation after the write and everything else. A confirmation would therefore read "labor rate is confirmed in the plant profile", with no figure attached. The approval draft is where to check the numbers before agreeing to the write.